**Q: I'm new to the Claude API skill. While running `/claude-api latency-optimize`, Claude gave me a set of choices to pick from instead of asking in a paragraph. What is that?**

That is the `AskUserQuestion` tool. It lets an agent put a decision to you as a structured question with concrete options instead of free-text prose, and a single call can carry several decisions.

In the `latency-optimize` workflow, which cuts the time per completed task, the agent uses it for decisions such as the cost limit or which result to apply. It writes its findings in the reply first and then makes the call. Each question offers two to four options, with the recommended one listed first and labelled "(Recommended)". The questions about restrictions, batched in a first reply, use "(Default)" instead. Later calls usually hold one decision.